**Q: `tools/list` in the MCP Inspector CLI gives me a one-line count of schema problems but no detail. How do I see them, and can they fail a pipeline?**

Add `--strict`. Used with `--method tools/list`, it reports tool-schema portability problems in full on stderr, giving the path, the issue and a suggested fix for each. It also turns the check into a gate: the run exits `6` if any finding is error-severity.

```bash
mcp-inspector --cli <server> --method tools/list --strict > /dev/null
```

Here `<server>` stands for your stdio command, URL, or `--config`/`--server` flags. The one-line count you saw is what `tools/list` prints without `--strict`. Under `--format json`, the findings are folded into the output as `schemaFindings`.